Logging a call from a Zoom or Gong transcript in the `call-prep` skill takes a conversation intelligence connector, and finding meetings automatically in `call-prep` and `weekly-prep-brief` takes a calendar connector. Neither is mandatory in the Common Room plugin for Claude. When transcripts are unavailable, `call-prep` requests the user's notes, and when no calendar is linked, the two skills request the meeting details from the user.